Nadia, a solo developer, tests OAuth-protected MCP servers daily from a container. She wants one command for a shell alias that remembers her servers and logins between runs without leaving tokens in plaintext on disk.

The MCP Inspector image does this with a data volume and a key file. Assuming she has already generated a key at `~/.config/mcp-inspector/secret-key`, the command is:

```bash
docker run --rm -p 127.0.0.1:6274:6274 \
  -v mcp-inspector-data:/home/node/.mcp-inspector \
  -v "$HOME/.config/mcp-inspector/secret-key:/run/secrets/mcp_inspector_secret_key:ro" \
  -e MCP_INSPECTOR_SECRET_KEY_FILE=/run/secrets/mcp_inspector_secret_key \
  ghcr.io/modelcontextprotocol/inspector
```

The first `-v` keeps the server list, OAuth state and secrets. The second mounts the key read-only, and `MCP_INSPECTOR_SECRET_KEY_FILE` tells the Inspector where to find it. The `127.0.0.1:` prefix limits the published port to loopback. Nadia supplies the same key on every run, and even encrypted, secrets on disk carry moderate risk.